When Anthropic reads a valid set of findings from your team, it updates the document that opened the investigation. The original JSON in your Case bucket is rewritten, and its status switches from `open` to `closed`. A team using Enterprise Frontier Safeguards, a beta feature, therefore watches the request that Anthropic wrote rather than its own response file in `review-responses/`. The field to watch is `status.type`, and it lives in the Safety Case file, which describes the messages Anthropic asked you to investigate.